The six-month success criteria of the Model Context Protocol (MCP) Governance Working Group, dated by 2027 Q2 on the assumption of charter approval in November 2026, include two document goals. The decision-recording convention, which covers what is decided, who ratifies it and where, must be adopted and applied to at least 3 recorded meetings. The values doc must land in `docs/community/`, and its draft must first have received at least 3 substantive community comments.